**Q: What makes a peer set poorly matched, per Anthropic's comps-analysis skill?**

Three comparability red flags are named in the comps-analysis skill in anthropics/financial-services, which guides the building of comparable company analyses ("comps"). Different fiscal year ends are the first, because they cause timing problems. Mixing pure-play companies, which focus on one line of business, with conglomerates is the second. The third is labeling materially different business models as "comps". These flags concern whether the companies belong together in a peer set at all, and the skill lists them alongside separate red flags for data quality and for valuation.